A tabletop game tool asks Claude for long campaign write-ups in one Messages API call and waits for the whole reply. The longest jobs fail, some with a 504 and some with a 500, and the developer files them as two separate bugs.

Both may be the same problem. A 504 `timeout_error` means the request timed out while processing. The Claude API also returns `timeout_error` with other status codes, such as a 500 when a request reaches the server's time limit before the response starts. Reading the `type` in the response's `error` object shows whether a 500 is a `timeout_error` or an `api_error`.

For long-running Messages API requests, the fix is the streaming Messages API, which delivers the response over server-sent events (SSE). After switching, the tool must handle errors inside the stream, because they can occur after a 200 and the SDK doesn't retry them.